**Enterprise Frontier Safeguards**, listed under **Programs** in Anthropic's Verification Portal, is where a platform performs the Anthropic half of EFS enrollment for Claude Models on Google Cloud (Google managed). EFS is in beta. Inside it, **Google Cloud projects** lists projects that can be turned on, and the platform turns on the one that calls Claude. A project absent from that list is a matter for the platform's Anthropic account team. Google's half of the enrollment comes after this step.